A flashcard app for Portuguese learners generates example sentences with Claude. Its developer remembers a forum post listing the settings that control how hard the model works, and plans to paste one of those values into the config to trim spend.

The setting is `effort`, and a remembered list is the wrong place to get its values. Whether a given Claude model accepts `effort`, which levels it supports, and what happens when `thinking` or `effort` is omitted are per-model details that change across releases. The live Models API or current documentation answers them for the exact model that the app calls, and none of them should be assumed.

Once the supported levels are confirmed, lowering `effort` is still a tradeoff, exchanging cost for intelligence. It comes after free wins such as prompt caching and batch processing, and is tested against an eval one change at a time.